How can a researcher get AI help with sensitive data while keeping the data unshared? How does one request an answer whose code, assumptions and sources are visible enough to check? And once an entire workflow has been handed off, how is the trustworthiness of the result tested? These three abilities are what a learner should have after completing Claude Academy's AI Fluency for Scientists, a beta course.